Anthropic's Founder's Playbook gives Claude Cowork a design job once a Launch stage founder's operational audit, the inventory of tasks, decisions and workflows the founder handles, is complete. The founder uses Claude Cowork to design the workflow logic for the automation candidates, the items the audit marked for automation. That logic covers what triggers each workflow, what the decision rules are, what the output looks like, and where it goes when it's done.